The card for approving a subagent's plan in Claude Code was changed to offer two choices in version 2.1.326 (November 16, 2026). One read "Yes, and switch to default (ask each time) for this session" and the other read "No". The user picked between them with the arrow keys and Enter. Typed text moved to No.